**Final reports that open with the result**

Someone returning to a finished agent run can be given the outcome immediately, with the supporting detail placed below it. During the run, a single sentence of plan before the first tool call and brief notes on important findings or changes of direction keep messages sparse. Claude Opus 5, which otherwise narrates readily, can be asked for that pattern with this narration-reducing prompt:

```text
Before your first tool call, say in one sentence what you're about to do. While working, give a brief update only when you find something important or change direction. When you finish, lead with the outcome: your first sentence should answer "what happened" or "what did you find," with supporting detail after it for readers who want it.
```